**Adding, removing and listing DNC list phone numbers in Zoom Contact Center**

Phone numbers are added to and removed from a campaign DNC list in batches in the Zoom Contact Center API. Both actions, along with reading the numbers, use `/contact_center/outbound_campaign/dnc_lists/{dncListId}/phones`. Batch creation is a POST named `batchCreateCampaignDncListPhones`, and listing is a GET named `listCampaignDncListPhones`. Batch deletion is a DELETE whose operation ID, as given in the Zoom plugin's rest-api reference in anthropics/knowledge-work-plugins, ends in the singular: `batchDeleteCampaignDncListPhone`.